"Move everything" lets an owner of a Team or Enterprise organization move all work from standalone Claude Design into Claude at once, and the move can't be undone. Before clicking it, the owner should check people's roles, turn on the Design systems setting if design systems should move, and review Organization-wide sharing. People need advance notice too: their standalone copies become read-only, private ones included, and they can't move several projects at once while the move runs.